**Q: A colleague said worktree hooks can slip out of our launcher's sandbox in Claude Desktop. Is there anything to that?**

Your colleague is right. With a sandboxed corporate launcher on macOS, a command that Claude runs can add a worktree hook to the repository's Claude Code settings. Claude Desktop on 3P then runs that hook itself, outside both the launcher and your sandbox. Worktree hooks that come from a user's plugin run outside it as well.

To prevent this, set `allowManagedHooksOnly` to `true` in Claude Code's managed settings:

```json
"allowManagedHooksOnly": true
```

The setting stops more than worktree hooks, so check what else it turns off before you roll it out.